Two values that look different as text can still match when a Model Context Protocol (MCP) server checks headers against the body under Streamable HTTP revision 2026-07-28. For integer parameters, `42.0` and `42` count as equal, because servers SHOULD use a numeric comparison rather than a string comparison. An `Mcp-Name` or `Mcp-Param-{Name}` header value wrapped in the prefix `=?base64?` and the suffix `?=` also differs from its body counterpart until it is unwrapped, so servers MUST decode it first and compare afterward. That wrapper is the Base64 sentinel encoding.